A contracts administrator knows a supplier by its brand, but the signed papers carry a different corporate name, and some deals went through a subsidiary. She worries that a search on one name will miss half the record. The vendor-check skill of Anthropic's Legal Productivity Plugin, in anthropics/knowledge-work-plugins, addresses this in its first step. It tells Claude to handle common variations: full legal name versus trade name ("Alphabet Inc." vs. "Google"), abbreviations ("AWS" vs. "Amazon Web Services"), and parent/subsidiary relationships. When the name is ambiguous, Claude is told to ask the user to clarify. For a vendor group with multiple subsidiaries, Claude is told to ask whether she wants a specific entity checked or the entire group.